What should the history say about a job that was cut off halfway? A translation agency's developer faces this question. Claude started translating a product manual in the background, the service shut down, and the conversation still shows the job as underway.

With async tools on the Claude Messages API, the application ends a stopped call by adding a `tool_result` block to `messages`. The block carries the call's `tool_use_id` and `"status": "failed"`, and its content starts with whatever identifies the work. In Python:

```python
result = {
    "type": "tool_result",
    "tool_use_id": tool_use_id,
    "content": "manual-de: This tool call was stopped before it finished. Its outcome is unknown.",
    "status": "failed",
}
```

Here `manual-de` names the job, just as Anthropic's tutorial puts the package name of a test run in front of the same two sentences. The wording claims neither success nor a known cause. Adding the block requires no request, and it takes effect when the saved conversation is sent again.